Claude Science supports what Anthropic's product guide calls surgical figure iteration: a scientist revises a figure using plain language, and every version is saved. It also drafts methods sections, working from the artifact's provenance bundle, the record of where the artifact came from. Both use cases belong to the guide's "Polish and publish" stage, where results are turned into defensible outputs.